A monitoring engineer needs a URL that shows whether the dispatcher is up, and she has no pod credentials to send with the check.

`cma-dispatcher` in anthropics/anthropic-cli serves HTTPS on `:8443` by default (`-listen`), and `GET /healthz` fits her need: it is unauthenticated and answers 200. Routes match the exact path and the exact method, so the check must use `GET` and precisely `/healthz`.

The other route, `GET /work-item`, is what sandbox pods call to collect their session's work, and it does require authentication. The identity model follows `-claim-mode`: a service-account token verified by a Kubernetes TokenReview on the claim path (`sandbox_claim`), or a per-sandbox nonce on the direct path (`direct`). Nothing but the pod UID resolved from that identity selects the work item.